A privacy lawyer whose company already operates under European data protection rules is reviewing a loyalty program that needs an assessment. Nobody on the business side can tell him the legal ground for using the data.

The use-case-triage skill in the privacy-legal plugin of Anthropic's claude-for-legal repository includes a lawful basis line for this case. It applies when GDPR is in the team's configured regulatory footprint and the result is PIA REQUIRED or DPIA MANDATORY, meaning that a Privacy Impact Assessment or a data protection impact assessment is needed.

Claude is told to state the basis as Consent, Contract, Legitimate Interest or Legal Obligation. When none can be settled at triage, the line is marked "unclear — needs determination in PIA." Triage only decides whether an assessment is needed and on what terms, while the `pia-generation` skill does the deeper work.